Last spring, a marketing agency finished work for several clients and archived the stored logins its agents had used for their ad accounts. The administrator considers them gone and is now preparing to move self-hosted Claude Managed Agents from 0.18.0 to 0.20.0.

They may not be gone. For vaults or credentials archived before 0.20.0, the secrets can stay in the database or in the secret manager. Archiving on an earlier release is therefore not enough to be sure that those old ad account logins have been removed.

The step to take is deletion: find each vault and credential that was archived on an earlier release and delete it. The timing is flexible, because the deletion can happen either before or after the upgrade. The agency can handle it outside the maintenance window and keep the downtime for the release switch itself.